**Silencing Claude in #announcements only**

*Q: We love having Claude in Slack, just not in our announcements channel. Will switching it off there throw away the instructions we wrote for it? Our other service is in Go, if that matters.*

The instructions survive. Update that one channel through the Claude Tag API (beta, Claude Enterprise organizations only) with `enabled` set to `false`, and its other settings stay as they are. In Python:

```python
client = anthropic.Anthropic()

channel = client.beta.organization.claude_tag.slack_channels.update(
    "slch_011CZkZmRt4vNq8sHbYw2KdX",
    settings={"enabled": False},
)

print(channel.settings.enabled)
```

The first argument is the channel's `slch_` ID, and the print shows the value now stored on the channel. For your Go service, the field is spelled `Enabled`, as it is in C#.